A tooling engineer wrote a script that posts a chat alert whenever an admin changes whether usage reports can name people. It keeps firing on days when nothing changed.

The script reads the Compliance API activity `claude_insights_attribution_setting_updated`. That type records an organization admin setting whether Smart Reports, which are aggregate analyses of the organization's usage over a date range, may be opened in the rendering that attributes findings to individual, identified members. When the setting is off, no member can open that rendering.

Every write is recorded, including one that saves the value already in place. In that case the activity's two values are equal, so the script should compare them and alert only when they differ.

```http
GET /v1/compliance/activities?activity_types[]=claude_insights_attribution_setting_updated
```